**I parsed `created_by` as a plain string when reading an organization invite from the Claude API. Was that wrong?**

Going by the example response of the Get Invite endpoint (`GET /v1/organizations/invites/{invite_id}`), yes: `created_by` is an object, not a string. It contains a `type` set to `"user_actor"` and a `user_id`. This excerpt shows the field as it appears in the example:

```json
{
  "created_by": {
    "type": "user_actor",
    "user_id": "user_01WxYzAbCdEfGhJkMnPqRsTu"
  }
}
```

If the string you were after is the user's ID, read it one level down, from `user_id` inside `created_by`. In the example that value is `user_01WxYzAbCdEfGhJkMnPqRsTu`.